**The typo was fixed, but the proofreader still sees it**

A web agency gives clients a proofreading assistant. A client corrects a headline, publishes, and types, "Look at the live page again." The reply still flags the old mistake.

The likely cause is that Claude's web fetch tool returned a cached copy. Because this user explicitly asked for the current page, the request should bypass the cache with `use_cache`, a parameter that requires `web_fetch_20260309` or later. In the Messages API request body, the `tools` array looks like this:

```json
{
  "tools": [
    {
      "type": "web_fetch_20260309",
      "name": "web_fetch",
      "use_cache": false
    }
  ]
}
```

The default is `true`, and ordinary requests should keep it, since going around the cache adds latency. `web_fetch_20260318` accepts the parameter too. Microsoft Foundry deployments hosted on Azure support only `web_fetch_20250910`, which lacks it.